Imagine a change that shortens the wait on a Claude API workload and also raises the cost per task. A measured latency search keeps it, notes the cost, and holds it out of the main set of kept changes that are switched on together. It is then tried as a single addition to that set, as is every other kept change with a price in money or in quality. A kept change of this kind is called a trade.